**The Startup Lifecycle in Anthropic's Founder's Playbook**

Anthropic's guide "The Founder's Playbook: Building an AI-Native Startup," published on claude.com, opens with a chapter titled "The startup lifecycle, rebooted for 2026." Its starting claim is that AI is reshaping how startups are built. The guide offers two signs of the change. Founders who have never written a line of code are shipping production applications, and the lean 10-person unicorn has gone from a scrappy underdog story to a deliberate plan of action.

Behind that claim sits a list of work that, according to the playbook, AI can do in 2026. It can write production code, conduct market research, synthesize competitive landscapes, draft investor materials and automate operational workflows.

The playbook sets these abilities against the traditional startup growth arc, which assumes that the path from idea to scale runs validate → raise → hire → build → raise again → grow → hire more → repeat. That arc carried an expectation that each new phase of the lifecycle would require a bigger team, a different skill set and a fresh funding round. The guide argues that AI has erased this expectation.

In response, the playbook remaps the four core stages of the startup journey: Idea, MVP (minimum viable product), Launch and Scale. It examines what each stage looks like when AI is core to a company's technical and organizational development, what the right tools are for each phase, and how founders who use those tools are compressing timelines.